**Two orders compared, one recommendation returned**

A user asks whether a 25% discount or a $15 coupon should come first on a $120 jacket. A good reply requires calculating both orders, yet the user wants only the recommendation. A supported Claude model such as Claude Opus 5.6 can do the comparison beforehand, much like figuring on a notepad, and keep that work out of the reply. In the Claude API response, the working is represented by its own blocks, placed before the answer. Claude Platform calls this feature thinking, and those blocks are thinking blocks.